**Q: On Bedrock, my `PostToolUse` hook sometimes reports success with no output for a long command. What's happening?**

This matches a change in Claude Code 2.1.352. On Bedrock, Vertex and Foundry, or with telemetry off, commands over a minute old move to the background when a subagent has a message. It doesn't happen in `claude -p` or on self-hosted runners.

For a command moved this way, `PostToolUse` hooks see an empty success, with no output. You can avoid that with an environment variable:

```
CLAUDE_CODE_DISABLE_BACKGROUND_TASKS=1
```

Weigh the cost before setting it, because it turns off all background tasks, and not only this automatic move.